Some contract terms need to go up the approval chain whatever the deal is worth, and unlimited liability and unfavorable IP are the examples given in Anthropic's commercial-legal plugin. The plugin lists these automatic triggers after any dollar thresholds the user mentioned. Ahead of both is a table stating who can approve, what each person can approve without escalating, whom they escalate to, and by what channel, such as Slack or email. The cold-start interview writes all three parts under Escalation in the team's practice profile.